**Worked example: inviting a colleague through the Claude API**

An administrator wants two colleagues to join an organization and uses the Claude API's organization Invites endpoints. The starting point is Create Invite, which invites a user to the organization by email:

```
POST /v1/organizations/invites
```

Suppose that for the first colleague the result is HTTP status 400 with the code `already_member`. That code means the email address already belongs to a user in the organization, and the error message names the user. The colleague is a member already.

Suppose that for the second colleague the result is also a 400, this time with the code `invite_already_exists`. A pending invite already exists for that address, and the message names the invite in question.

The administrator can look at the existing invites in two ways. List Invites lists the organization's invites, and Get Invite retrieves a single one by its ID:

```
GET /v1/organizations/invites
GET /v1/organizations/invites/{invite_id}
```

If the administrator decides that the pending invite should not stand, Delete Invite is the operation for it. It deletes a pending invite and uses the same path as Get Invite with a different HTTP method:

```
DELETE /v1/organizations/invites/{invite_id}
```

In both single-invite calls, `{invite_id}` is a placeholder for the ID of the invite concerned.